Oluwaseun administers a retailer's Azure environment and can upload files to its website. An ECDSA P-384 key already exists in the team's vault. Her developers are waiting for her to prove the domain is theirs so they can publish an inventory server to the official MCP Registry, which is in preview.

HTTP authentication with Azure Key Vault fits: the key is named by vault and key name, and the proof is a file on the site. In the server project directory she runs:

```bash
mcp-publisher login http azure-key-vault --domain="${MY_DOMAIN}" --vault "${MY_KEY_VAULT}" --key "${MY_KEY_NAME}"
```

On the first attempt, `mcp-publisher` shows an "Expected proof record" containing the public key:

```text
v=MCPv1; k=ecdsap384; p=${PUBLIC_KEY}
```

That line goes into `./mcp-registry-auth`. She hosts the file at `/.well-known/mcp-registry-auth` on the domain, then repeats the command to complete the login.